**Q: Reviewing a PR that drops the `permission_policy` line from an agent file. The `ant apply` dry run shows no change. Safe to merge?**

An empty plan proves little here. Deleting a nested key from a Claude Managed Agents file carries two risks that Anthropic's `ant apply` does not display. It can report no change and keep the old value, so the author's intent is not applied. Then any other update to that agent can reset the key to its default, with nothing about it in the plan.

Ask the author to state the intended policy in full, even if it is the default:

```yaml
default_config: {permission_policy: {type: auto}}
```

Keys under `metadata` behave differently: deleting one does remove it.